**How the same malformed tool input looks from three kinds of Claude API client**

Imagine that a streamed response contains a `tool_use` block whose `contents` string has an unescaped quote in the middle. The tool has `eager_input_streaming: true`, so the API did not check the parameter. What the developer sees depends on the client layer.

**Raw SSE or cURL.** This client owns the parsing. It accumulates the `partial_json` fragments, applies a strict `JSON.parse`, and then validates the result against the tool's schema.

**The Python or TypeScript SDK stream.** Both SDKs parse tolerantly. The stray quote can end the string early, the trailing garbage is dropped, and the code often receives a truncated object with no exception, which is why schema validation cannot be skipped. JSON that is beyond parsing does raise. In Python it arrives as a `ValueError` from the stream iterator, so the whole `with` block is guarded:

```python
for attempt in range(3):
    try:
        with client.messages.stream(**request) as stream:
            message = stream.get_final_message()
        break
    except ValueError:
        if attempt == 2:
            raise
```

Here `request` holds the application's request parameters, and three attempts is an example cap. The request is sent again because the unfinished block left no `tool_use_id` to answer.

**The tool runner (beta), in Python or TypeScript.** Unparseable JSON produces the same error, raised from the runner's iteration. The guard goes around the loop. An error `tool_result` is impossible without a `tool_use_id`, so the client re-issues the request here too.